**Bing Webmaster Tools by Markifact: an overview**

Bing Webmaster Tools by Markifact is a plugin in the Claude marketplace. Its stated purpose has two halves: managing Bing Webmaster Tools and reporting on it, both from inside Claude. The listing credits this work to what it calls "Markifact's Bing Webmaster Tools MCP".

The managing half covers three kinds of action. According to the marketplace listing, the MCP submits URLs and sitemaps, it blocks URLs and unblocks them again, and it adds and verifies sites. One condition applies to all of these changes, and the listing words it this way: "Every change waits for your approval." A submission or a block therefore goes ahead only after the user has agreed to it.

The reporting half covers five subjects. The listing says that the MCP reports on Bing clicks, impressions, positions, crawl stats and keyword research.

Three items are included in the plugin. The first, labelled Markifact, is a connection to api.markifact.com. The other two are components named bing-webmaster and getting-started.

In summary, the plugin's listed scope is as follows:

- **Actions:** submitting URLs and sitemaps, blocking and unblocking URLs, adding and verifying sites, with each change held for approval.
- **Reports:** clicks, impressions, positions, crawl stats and keyword research for Bing.
- **Contents:** the Markifact connection to api.markifact.com, bing-webmaster and getting-started.